**Wait answer text, case by case**

A wait answer is the `tool_result` that replies to Claude's `wait` call with async tools on the Claude API. Anthropic recommends wording that tells Claude how the wait ended, and the API doesn't check it.

| Late result in the message? | Call left running? | `content` |
| --- | --- | --- |
| Yes, running or final | Either | `A result arrived.` |
| No | Yes | `No news. The wait ended after {seconds} seconds.` |
| No | No | `No call is running.` |

Replace `{seconds}` with the whole seconds you held the call unanswered, or `0` if you didn't hold it.